An Update Agent call for Claude Managed Agents (beta) on Amazon Bedrock can be made with curl. The request is signed with AWS Signature Version 4 (SigV4) through `--aws-sigv4`, and it carries the headers `anthropic-version: 2026-10-21` and `anthropic-beta: managed-agents-2026-04-01`. This example replaces the system prompt of an agent whose current version is 1:

```bash
curl https://bedrock.$AWS_REGION.amazonaws.com/anthropic/v1/agents/$AGENT_ID \
    -H 'Content-Type: application/json' \
    -H 'anthropic-version: 2026-10-21' \
    -H 'anthropic-beta: managed-agents-2026-04-01' \
    --aws-sigv4 "aws:amz:$AWS_REGION:bedrock" \
    --user "$AWS_ACCESS_KEY_ID:$AWS_SECRET_ACCESS_KEY" \
    -H "x-amz-security-token: $AWS_SESSION_TOKEN" \
    -d '{
          "system": "You are a general-purpose agent that can research, write code, run commands, and use connected tools to complete the user'\''s task end to end.",
          "version": 1
        }'
```